**So did Anthropic build the risk analyst on its own and hand it over to Millennium?**

That isn't how Anthropic described it. As of August 2026, Millennium's own risk experts were building the digital risk analyst, an AI teammate for the firm's risk managers that is powered by Claude. Anthropic's research team and its applied AI team were working alongside those experts. The work was taking place in Millennium's AI lab, the investment firm's internal lab, which fits Anthropic's description of the project as a co-development between the two companies.